The `anthropic_rbac_group_member` resource, which records a User's membership in an RBAC Group in the Anthropic Terraform provider (public beta), has no required argument that can be updated in place. A change to `rbac_group_id`, the group's ID, replaces the resource. So does a change to `user_id`, the User's ID. Replacing here means that the resource is destroyed and then re-created.